Parsing code written for the `chat_metrics` (claude.ai) and `cowork_metrics` (Cowork) objects of List User Activity in the Claude API meets the same two field sets again elsewhere in the example response. The endpoint is `GET /v1/organizations/analytics/users`, in beta, for Claude Enterprise organizations with a `read:analytics` key. Activity recorded while Cowork's features inside claude.ai chat were turned on, a mode called Chat and Cowork unified, repeats the chat fields under `chat_cowork_unified_metrics.chat` and the Cowork fields under `chat_cowork_unified_metrics.sessions`. Where that mode is unavailable, the parent object is left out.